**Briefing: what four healthcare executives say about Claude**

Anthropic's healthcare solutions page for Claude carries statements from customer executives. This briefing covers four of them. Each statement is the speaker's own assessment.

**Premier.** David Zito, President Performance Services, says Claude handles the complex healthcare workflows that Premier's teams deal with daily "accurately and securely." Engineers are shipping faster, he reports, and consultants are delivering insights with unprecedented speed. In his view that combination of capability and velocity is critical when serving 4,400+ healthcare organizations.

**Heidi Health.** Co-Founder and CEO Dr. Thomas Kelly credits two Claude products. Claude's Agent SDK, he says, unlocked a step-change in how the company operates by converting rigid research processes into adaptive, compliant agents that scale across the organization. Claude Code streamlines the end-to-end development workflow, and Kelly sees faster execution, better alignment and a significant uplift in team productivity.

**Brellium.** Zach Rosen, CEO and Co-Founder, lists three roles for Claude: it powers Brellium's clinical extraction engine, cuts implementation timelines and gives the GTM (go-to-market) team dev-level capabilities. He links build speed to clinics: "The faster we build, the faster clinics get out of manual chart review and back to patients."

**Tomorrow Health.** Founder and CEO Vijay Kedar argues that home-based care is becoming the center of gravity in healthcare, although the infrastructure was never built for it. His company's frontier AI, powered by Claude, reimagines how care is coordinated, governed and delivered outside the hospital, he says.